Students at a university library ask a Claude-powered research helper questions, and it answers from retrieved articles. The developer's grading prompt asks a Claude judge how useful each answer feels on a five-point scale. Reading the grades, she cannot say what separates a 3 from a 4.

Rubric criteria for a Claude judge work best as concrete claims that can be checked, not as vague scales like "rate helpfulness 1-5". A claim such as "the response cites at least one source from the context" suits her app directly. For an assistant that answers coding questions, "the response does not fabricate API parameters" has the same checkable form. She replaces the scale with a list of such statements. The advice holds whether the rubric is used pointwise, to score one answer alone, or handed to a pairwise judge that chooses between two answers.